The `/security-review` command in Claude Code reports vulnerabilities in a codebase, and the work can continue from that report. Once Claude has identified the problems, the developer can ask it to implement the fixes directly. Security review therefore stays integrated into the development workflow, and issues get addressed at the point when they are easiest to resolve.